**Supplying the output half of an example pair**

Generating realistic inputs is half the battle in building ideal input/output pairs for a Claude prompt, and each input still needs an output to go with it. Writing that output by hand, starting from nothing, is one route. Letting Claude produce a draft and then adjusting it until it suits the developer is the other. The Claude Cookbook's August 2024 recipe on synthetic test data for prompt templates offers both routes and calls the finished outputs golden answers.